**I figured claude.ai checks our plugin repo every night or so. We pushed three days ago and members still see the old one. How long is the cycle?**

There is no cycle, because nothing syncs on a schedule. On a Team or Enterprise plan, a plugin marketplace (the Git repository listing your plugins) that you added in claude.ai organization settings syncs on two triggers. One is an Owner selecting **Re-sync**. The other is someone pushing to the repository's default branch while **Sync automatically** is turned on. With that setting off, a push doesn't start a sync, and waiting longer won't help. Ask an Owner to select **Re-sync** now, and turn on **Sync automatically** if you want future pushes to the default branch to reach members by themselves.